**Upgrading Claude Code and the prompt cache**

An upgrade of Claude Code typically changes the system prompt or the tool definitions. Both sit in the first layer of every request, and the prompt cache reuses content only when the start of a request matches what the API recently processed. As a result, the first conversation you start on the new version has no matching prefix and builds its cache from the top.